**`POST /changes/watch` (Google Drive API v3)**

`POST /changes/watch` sets up push notifications for the changes feed, the cursor-based log of every modification visible to a Google Drive user. The endpoint reference in the google-drive plugin of `anthropics/claude-tag-plugins` lists it as one of three changes endpoints. The other two are `GET /changes/startPageToken`, which gets the initial cursor, and `GET /changes`, which fetches changes since a cursor.

```
POST https://www.googleapis.com/drive/v3/changes/watch
Authorization: Bearer ${GOOGLE_ACCESS_TOKEN}
```